**Background behavior of `context: fork` skills in Claude Code**

A skill with `context: fork` runs in a separate subagent, and Claude Code can run that subagent in the background. You keep working while it runs, and its result arrives in the conversation when it completes. Where the skill is invoked matters:

- **Interactive terminal session**: the subagent runs in the background by default.
- **VS Code extension's chat panel or the Desktop app**: the subagent can run in the background or in the turn that invoked the skill.